**What to ask a project's owner when the delete keeps failing**

An administrator whose delete of a new-projects-experience project keeps failing often needs the owner's help. One request is that the owner delete the project in Claude, which is possible in most cases but can leave some sessions behind. If a thread is connected to the owner's computer, the other is to resolve that thread, delete it, or disconnect the computer from it in Claude; the administrator then resends the delete. When both approaches fail, the Anthropic representative needs the `request-id` response header. These steps address the Claude Compliance API's 409 "Project has sessions this API cannot delete".